**Q: I'm new to inventory logic. In the StockPilot workshop, when is the agent supposed to move stock between warehouses instead of buying more?**

The reorder-policy skill in Anthropic's `anthropics/cwc-workshops` repository addresses the case where one warehouse is low and another has surplus. It says to transfer when three conditions hold together: the surplus warehouse has more than 30 days of cover for itself, the 3–5 day transfer beats the best supplier lead time, and the quantity needed is about 200 units or fewer (written "≲200"). Days of cover is stock on hand divided by average daily sales. WH-CENTRAL is the default source warehouse for a transfer.